**`mid-conversation-tool-changes-2026-07-01`: scope and limit**

`mid-conversation-tool-changes-2026-07-01` is a Claude beta header that enables `tool_addition` and `tool_removal` blocks, which add and remove tools between turns by reference to a name declared in `tools[]`. It cannot change a tool under its existing name. Unless `inline-tools-2026-09-15` is in use, no block is able to do that. This Python message is within the header's scope, and it must sit immediately before an assistant message or last in `messages`:

```python
{"role": "system", "content": [
    {"type": "tool_removal", "tool": {"type": "tool_reference", "name": "get_weather"}},
]}
```